`/workspace` is the agent's working tree inside each per-session container of the MongoDB cookbook's self-hosted sandbox for Claude Managed Agents, and it is also where skills download. The directory is backed by a per-session Docker volume named `cma-ws-<session_id>`. Because the volume outlives any single container, the working tree and the downloaded skills survive across containers for one session. When the data is no longer wanted, `docker volume rm` discards the volume.